When an MCP connector doesn't appear in the Claude Office add-in and no error is displayed, a mistyped or never-set key is the first thing to look for. The add-in drops a connector quietly if one of the placeholders in its `mcp_servers` entry cannot be filled from the manifest params, extension attrs or bootstrap response. The place to start, according to Anthropic's claude-for-msft-365-install plugin, is that entry's `{{key}}` templates.